**Same edited history, possibly different results**

An identical request, with a system prompt altered after Claude wrote its thinking, can be rejected with a 400 error by one Claude model and accepted by another. With `prefix_mismatch_behavior` unset and outside the Message Batches API, Claude Opus 5.6 rejects it, whereas Claude Opus 5.5 may reject it or let it through. For that reason a careful integration plans for rejection and for the no-error outcome alike. In both outcomes the request failed the prefix check on thinking blocks, whose result depends on the model.